`System`, a field of `anthropic.BetaAgentUpdateParams` in the Anthropic Go SDK, carries a replacement system prompt for a Claude Managed Agents (beta) agent. It is passed to `client.Beta.Agents.Update` alongside the agent's existing version number. Since changing an agent creates a new version, the returned object reports the new number in `updatedAgent.Version`.

```go
updatedAgent, err := client.Beta.Agents.Update(ctx, agent.ID, anthropic.BetaAgentUpdateParams{
    Version: anthropic.Int(agent.Version),
    System:  anthropic.String("You are a helpful coding agent. Always write tests."),
})
if err != nil {
    panic(err)
}
fmt.Printf("New version: %d\n", updatedAgent.Version)
```